Oksana leads tooling for a travel company on Claude Enterprise. For a weekly team meeting she wants a one-line summary per plugin showing what a scan of its content found and how it is set to be installed.

The Get Plugin endpoint of the Claude Plugins API, `GET /v1/organizations/plugins/{plugin_id}`, supplies those values. An example response includes these fields:

```json
{
  "content_scan": {
    "assessment": "warn",
    "reason": "credential_exposure",
    "status": "completed"
  },
  "organization_installation_preference": "auto_install",
  "organization_installation_preference_inherited": true,
  "reach": "contained"
}
```

`content_scan` is an object with three fields: `status`, `assessment` and `reason`. Beside it sit `reach`, `organization_installation_preference` and the boolean `organization_installation_preference_inherited`. The values shown are examples, so Oksana's script prints whatever arrives and highlights a row like this one, where an `assessment` of `warn` appears with `auto_install`. The Plugins API is not offered to Claude Platform (Claude Console) organizations or to organizations with HIPAA readiness enabled.